Rasheed manages operations at an architecture studio on Claude's Team plan. A colleague mentioned some add-on to the plan's normal allowance, and Rasheed wants to know whether the studio is eligible and where to see how much of the allowance has been used.

The feature is usage credits, which can be enabled on Pro, Max, Ultra, Team and seat-based Enterprise Claude plans. On those plans, the usage settings page at Settings > Usage also shows how much of the plan's limit has been used. The instructions for enabling credits depend on the plan and are in two Claude Help Center articles: "Manage usage credits for paid Claude plans" and "Manage usage credits for Team and seat-based Enterprise plans." Because the studio is on Team, Rasheed should follow the second one.